`Acme Supply`, `ACME SUPPLY #4412` and `ACME SUPPLY CO` look like three names but usually point to a single vendor. They vary only in capitalization, an added number and a suffix, which counts as ordinary noise on printed bills. Claude is told to look past such differences when pairing a printed name with its ledger record, a step that precedes coding. The vendor matching instruction is in ap-processor, a skill in the Small Business plugin by Anthropic.